**GitHub lookups continue while GitLab and Gerrit status stops**

A branch name from a Code session in Claude Desktop on third-party (3P) can reach the repository's GitHub host even before anyone pushes the branch. The app searches for that name there, signed in as the user, to locate the session's pull request. An administrator can stop the app from reading the status of GitLab merge requests and Gerrit changes, but the key that does so leaves this GitHub behavior in place. The key is `disableNonessentialServices`, set to `true` in managed configuration.